**Details shown for a listed skill version**

When a version was created, what it is called and which skill it belongs to all appear in the sample successful (HTTP 200) reply from `GET /v1/skills/{skill_id}/versions`, a beta Claude API endpoint. The creation time, such as "2024-10-30T23:58:27.427722Z", is in `created_at`. The skill's identifier, such as "skill_01JAbcdefghijklmnopqrstuvw", is in `skill_id`. The remaining keys are `id`, `name`, `description` and `type`, the last set to "skill_version". These objects fill the `data` array of List Skill Versions.